The `/skills` command in Claude Code is the check that follows installation of the single-cell-rna-qc skill, which performs quality control on single-cell RNA-seq data. Once the skill's ZIP file has been unzipped so that `SKILL.md` is at `~/.claude/skills/single-cell-rna-qc/SKILL.md`, start Claude Code and run:

```
/skills
```

Then look for single-cell-rna-qc in the list.